**The `rows` prop of `Input` in a Claude Code mod**

`rows` turns the `Input` text field of a Claude Code mod into a field that holds several lines. Set it to 2 or more for content such as a note or a commit message:

```javascript
const noop = () => {}

Input({
  key: 'note',
  label: 'Note',
  placeholder: 'Write a note',
  rows: 4,
  onSubmit: noop,
})
```

The prop requires Claude Code v2.1.301 or later, and earlier versions keep the field at one line. The terminal and the Desktop app draw the rows, while the VS Code extension shows a one-line field.